**Starter exercise: rules for a thin wrapper around the Files API**

New members of a platform team can learn the Claude Files API by drafting a small wrapper. Four rules define it.

**Rule 1: default to the stable namespace.** Standard file work uses `client.files` in Python, TypeScript and Ruby, `client.Files` in C# and Go, `client.files()` in Java and Rust, and `$client->files` in PHP. The wrapper switches to the beta namespace only for a Files feature that is in beta, and then passes that feature's beta.

**Rule 2: repair names before uploading.** The API returns 400 for a name shorter than 1 character or longer than 255, and for one that contains `<`, `>`, `:`, `"`, `|`, `?`, `*`, `\`, `/` or Unicode characters 0–31. This Python function substitutes an underscore for each forbidden character:

```python
def clean_name(name):
    cleaned = "".join(
        "_" if ch in '<>:"|?*\\/' or ord(ch) <= 31 else ch
        for ch in name
    )
    return cleaned[:255] or "untitled"
```

**Rule 3: pace the calls.** Uploads, downloads, listings, metadata reads and deletions are free, yet file-related calls are held to approximately 500 requests per minute. A team that needs more writes to sales@anthropic.com.

**Rule 4: log three fields from each failure.** An error body is JSON with `"type": "error"` at the top, an `error` object containing `type` and `message`, and a `request_id`. For a parsed body:

```python
def describe(body):
    return body["error"]["type"], body["error"]["message"], body["request_id"]
```

A `file_id` that is missing or out of the caller's reach returns status 404, and the first value is `not_found_error`.